The Scheduled Repository Reviewer, a standalone Claude Agent SDK recipe in anthropics/claude-cookbooks, has a typed failure path and greppable output. Its `VERDICT:` line is printed from the structured reply's own field. Its completion line is printed only after verified success. A narrow catch of `ResultError` handles the case where a run exceeds one of its bounds, making the process exit non-zero with `REVIEW-RUN-INCOMPLETE`.